**Inheriting a script that calls four different Claude Enterprise report URLs**

An engineer takes over a nightly script that pulls organization usage, organization cost, per-user usage and per-user cost from four separate URLs under `/v1/organizations/analytics/`. Those are `usage_report`, `cost_report`, `user_usage_report` and `user_cost_report`, the legacy reports of the Claude Enterprise Analytics API. The script can keep running, because all four remain supported. If the engineer rewrites it, the newer target has only two endpoints, one for usage and one for cost: `/analytics/usage` and `/analytics/cost`, together called the Usage and Cost Analytics API (beta).